The §512(g) compliance check in the takedown skill of Anthropic's claude-for-legal ip-legal plugin looks at the host, meaning the service provider that removed content after a DMCA notice. In respond mode, Claude is told to ask whether the host gave the content owner notice and an opportunity to counter. If the host acted without giving that chance, the skill classifies the failure as a separate issue with the host, and not as an issue with the party that sent the takedown.